A legal operations manager notices two documents planned for the same new AI feature and asks whether one of them can be dropped.

One is the feature risk assessment (FRA), written by the `feature-risk-assessment` skill in Anthropic's Product Counsel plugin (`product-legal`, in the `claude-for-legal` repository). When an AI feature triggered the deep dive, which the skill says is often the case, it hands off to AI governance with this command, run in parallel or immediately after:

```
/ai-governance-legal:aia-generation [feature]
```

That command generates the other document, the AIA. According to the skill, the two are not duplicates. The FRA is a product-legal decision doc that frames the decision about the feature. The AIA is the governance record, documenting the AI system specifically in the format AI governance needs. Each serves its own purpose, so she keeps both on the plan.